**A teammate told me that with the Zoom Meeting SDK on macOS we ought to keep a standing list of pre-release checks for things that only a host can do, and for webinars too. Is that really a recommended practice?**

Yes, your teammate has it right. The partner-built Zoom plugin for Claude, found in Anthropic's knowledge-work-plugins GitHub repository, includes a versioning and compatibility reference for the macOS Meeting SDK, and one of its compatibility practices reads: "Maintain a release checklist for host-only and webinar-specific flows." Two categories are named there, the flows that are available only to a host and the flows that are specific to webinars. The reference does not spell out the items for the checklist, so your team writes and maintains those for its own app.